Someone who wants only consumer protection news or only competition news from the FTC can subscribe by topic, using `press-release-consumer-protection.xml` or `press-release-competition.xml`. Blog content has its own address, `ftc.gov/feeds/business-blog.xml`. For settlements, enforcement, rules and blog posts together, the reg-feed-watcher catalog in Anthropic's regulatory-legal plugin (URLs checked as of May 2026) lists the general, no-auth RSS feed, FTC Press Releases, at `https://www.ftc.gov/feeds/press-release.xml`.